**Q: Does anything change for user profiles if our access to Claude comes through a cloud platform? I was going to follow the general setup steps.**

Yes, your starting point changes. An organization that uses Claude through a cloud platform begins with Anthropic's guidance on using user profiles on a cloud platform. User profiles are the feature that lets Anthropic tell apart the traffic of each end customer, meaning each customer who uses Claude through your product. There is also a check to make around zero data retention (ZDR). If you plan to offer ZDR to your end customers, first ask your account team whether you can, and don't assume that it's available to you.